The file report-generation-prompt.md belongs to the GitHub repository anthropics/claude-code-monitoring-guide, which is titled the Claude Code ROI Measurement Guide. It supplies a prompt meant to be run with Claude Code's Linear MCP integration, the connection through which Claude Code reads a team's Linear data. Running that prompt generates a comprehensive productivity report. Within the wider guide, which covers telemetry setup, cost analysis, productivity metrics and return-on-investment calculations, this file serves the automated reporting part.